`CLAUDE_CODE_TRANSCRIPT_LOCAL_GC` was improved in Claude Code 2.1.296 on October 9, 2026. The change added a threshold to how it rewrites transcript files to free space: a large transcript file is no longer rewritten when the rewrite would free under 10% of that file. In that case the rewrite is skipped.